A TypeScript application that calls Claude via Microsoft Azure AI Foundry can authenticate in either of two ways. It can present an API key, or it can use Azure AD, also called Microsoft Entra, in place of a key. The Anthropic SDK for Microsoft Foundry (`@anthropic-ai/foundry-sdk`) handles both through its `AnthropicFoundry` constructor: a key goes in the `apiKey` option, and Azure AD authentication is set up through the `azureADTokenProvider` option.